**Textbook passage: who holds the conversation in a Streamlit app built on Claude**

In the Python sample from Anthropic's customer support agent guide, the conversation history lives in Streamlit's session state, and two components share it. The interface creates and displays the history. The `ChatBot` class, which wraps the Anthropic SDK, appends to it and sends it to Claude.

The interface seeds the list once, guarded by a check that `"messages"` is absent, and then hands the session state to the bot:

```python
if "messages" not in st.session_state:
    st.session_state.messages = [
        {"role": "user", "content": TASK_SPECIFIC_INSTRUCTIONS},
        {"role": "assistant", "content": "Understood"},
    ]

chatbot = ChatBot(st.session_state)
```

The opening pair consists of a user turn carrying the task instructions and a one-word assistant acknowledgment. Neither is meant for the customer, so the display loop starts at the third entry by iterating over `st.session_state.messages[2:]`. The bot, by contrast, passes the whole list as `messages`, so the pair is part of each request.

Getting a reply takes a single method call:

```python
with st.spinner("Eva is thinking..."):
    response_placeholder = st.empty()
    full_response = chatbot.process_user_input(user_msg)
    response_placeholder.markdown(full_response)
```

The spinner covers the wait, and the empty placeholder receives the finished text. The interface passes in `user_msg` and gets `full_response` back, while the API requests stay inside the class.

This division also shows what travels to another language. Streamlit is a Python framework, which is why the interface appears in Python only. The `ChatBot` class is the portable piece: its constructor stores whatever it is given as `self.session_state`, and its methods read and extend the `messages` list found there.